An operations manager at a logistics firm spends much of the day switching between the company's internal tools and enterprise apps, and she wants Claude to reach them as well. Browsing the Claude marketplace, she finds a plugin called Natoma, listed at claude.com/marketplace/plugins/natoma. Its tagline reads "Access all your internal tools, enterprise apps & data," which is the reach she has been looking for. The listing offers a single way in: a link labelled "Add to Claude," which opens in a new tab. To install Natoma, she goes to that marketplace page and follows the "Add to Claude" link.